**Q: New to this. What do I need in place before Claude can verify its own work? Some of my tasks are front end.**

In Claude Academy's AI-native SDLC playbook, the feedback loop, in which Claude checks its own work before you see it, has no prerequisites. It does need some infrastructure: a test suite and a build that run locally, each with a single command.

Your front-end tasks add one requirement. For UI work, Claude must be able to see the result of what it built. Give it either a browser tool or a screenshot utility wired in via MCP, the open standard for connecting tools to Claude.